**A handler that crashes on a malformed continue request**

Imagine a bug that drops `previous_message_id` from a continue turn on a Claude message thread (beta), or one that leaves `tools` or `system` in the body. The Messages API answers with status 400, and a handler that looks the failure up by code finds nothing to look up. Those two mistakes are examples of thread errors that arrive with no `error.details.error_code`, so the field has to be treated as optional.